The check schedule for risk detection in self-hosted Claude Managed Agents has two parts. An initial check of agent sessions starts when an administrator turns the feature on. After that, a check runs daily, at 6:00 AM UTC by default. Checks don't overlap, because one runs at a time. To use a different zone, set `console.timezone` to an IANA time zone and apply the change. Its default is `UTC`, and it also governs the times shown in emails.

```yaml
console:
  timezone: Asia/Tokyo
```